**`tools.mcp_toolset.default_config.permission_policy`**

`default_config.permission_policy` is an optional attribute of an `mcp_toolset` entry in the Anthropic Terraform provider's `anthropic_beta_agent` resource. It is the default permission policy for tools from the MCP server that the toolset names, and it defaults to `always_ask`. A `permission_policy` set on an individual tool in the toolset's `configs` list overrides it. The fragment below states the default value explicitly.

```terraform
mcp_toolset = {
  mcp_server_name = "example_server"
  default_config  = { permission_policy = { always_ask = {} } }
}
```